Which models can run in fast mode on Claude Models on Google Cloud (Anthropic managed) depends on the API surface. Messages API requests get it on Claude Opus 5.5, Claude Fable 5.2 and Claude Mythos 5.2. Inside Managed Agents, the list shrinks to Claude Opus 5.5 alone. For Claude Opus 5.5 on Messages, no `fast-mode-2026-02-01` beta flag belongs on the call; an ordinary request enables it with the `speed` field:

```json
{ "speed": "fast" }
```